Two engineers on a booking platform disagree about how to add a waitlist. One wants a quick change, the other wants a larger redesign, and their lead, Tomás, would like to see the options laid side by side before choosing.

In the Feature Dev plugin from the Claude marketplace, this is the job of the code-architect agent. It does not hand over a single plan. It proposes multiple implementation approaches, each with clear trade-offs, so the costs and benefits of every path are visible. Architecture design is the fourth of the plugin's seven phases, coming after discovery, codebase exploration and clarifying questions, and before any implementation. Tomás can run `/feature-dev` with a description of the waitlist and use the approaches from code-architect as the basis for the team's decision.